**I asked the agent for something while its scripts were running and no `agent.message` showed up. Did my client drop it?**

Not necessarily. In a Claude Managed Agents session with async tools, the reply might wait until a script gives output. It might also never arrive as that event: text in a response that also starts a script, or waits for one, might have no `agent.message`.

To make a report more likely while scripts are open, send a message that asks for one. In Python:

```python
client.beta.sessions.events.send(session.id, events=[{
    "type": "user.message",
    "content": [{"type": "text", "text": "Report your progress so far."}],
}])
```

This raises the odds without guaranteeing an event, so don't build a client that depends on receiving one.